**From a repeated task to a working skill**

Turning recurring work into something an AI agent can load on demand begins with spotting a task you repeat. Writing a SKILL.md file comes next, followed by adding whatever scripts and reference files its instructions point to. The resulting folder is then installed where the agent can find it, and finally tried on real tasks. This five-step sequence is how Anthropic describes the creation of an Agent Skill in its article "Building agents with Agent Skills."